**Q: Does the Zoom plugin's S2S OAuth with Redis example ask Zoom for a new token on every incoming request? That seems wasteful.**

No, it asks only when the cache is empty. In the Server-to-Server (S2S) OAuth with Redis example from the partner-built Zoom plugin (anthropics/knowledge-work-plugins), a request to a protected route such as `GET /api/users` first passes through the `tokenCheck` middleware. That middleware checks Redis for a cached token. If the token is missing, it requests a new one from Zoom and caches it with a TTL (time to live) of `expires_in` minus 10 seconds, where `expires_in` comes back in Zoom's token response. The caching call looks like this:

```javascript
await redis.setex('access_token', expires_in - 10, access_token);
```

Requests that arrive while the key is still in Redis reuse the cached token.